Sending a request to `/v1/messages` does not by itself mean the request falls under a zero data retention agreement with Anthropic. Coverage is decided feature by feature: code execution, for example, runs through that endpoint but is marked "No" in Anthropic's feature eligibility table, so it is excluded. The arrangement that works this way is Legacy ZDR (legacy zero data retention), which reaches the Claude Messages and Token Counting APIs for the features the table shows as eligible.